The `tickets.json` file is one of two data files for the `support` tool category in the freeform breakout of Anthropic's Agent SDK workshop, the other being `customers.json`. It holds a JSON array of tickets whose IDs are prefixed `T-`. A ticket also has `customer_id`, `subject`, `status`, `priority` and `thread` fields, and every message inside `thread` has `from`, `at` and `body`:

```json
[{"id": "T-...", "customer_id": "C-...", "subject": "...", "status": "open", "priority": "...", "thread": [{"from": "...", "at": "...", "body": "..."}]}]
```